**Before we ship: is there a checklist for hardening a federation rule that accepts Google-signed tokens for the Claude API?**

Make the rule's `match` block as narrow as your use case allows. For Workload Identity Federation from Google Cloud, four controls do that:

1. **`claims.sub`:** the service account's full numeric unique ID, matched exactly. Never use `subject_prefix` for Google tokens, since a trailing `*` matches arbitrary service accounts in every Google Cloud project.
2. **`claims.email`:** the readable service account address, required alongside `sub`.
3. **`audience`:** the exact value requested from the metadata server, so tokens issued for other consumers are rejected.
4. **`condition`:** on Google Kubernetes Engine, for `format=full` tokens, something like `claims.google.compute_engine.project_id == "my-project"` to limit the rule to one project's nodes.